**`user.interrupt` and workflow runs in Claude Managed Agents**

`user.interrupt` is the event a client sends to stop an agent's turn in a Claude Managed Agents session (beta, header `managed-agents-2026-04-01`). Sent with no `session_thread_id`, or with the primary thread's ID, it stops the turn and nothing more: it ends no workflow run. A workflow run is the background execution of a program that the agent wrote to run many agents. After the interrupt, the session's runs might pause or might keep running, and their events might not show which happened.

With the Python SDK:

```python
client.beta.sessions.events.send(
    session_id,
    events=[{"type": "user.interrupt"}],
)
```